`managed-agents-2026-04-01` is the beta header that the Files API requires when a list is filtered by `scope_id`, the parameter that selects one Claude Managed Agents session's files. The `client.beta.files` namespace does not add this header by itself, so it has to be passed explicitly through `betas`. In the TypeScript SDK:

```ts
client.beta.files.list({
  scope_id: session.id,
  betas: ["managed-agents-2026-04-01"],
});
```

Raw HTTP clients send `anthropic-beta: managed-agents-2026-04-01`.